**Datadog v2 downtime read, update and cancel endpoints**

`GET /api/v2/downtime` lists Datadog downtimes (scheduled suppressions of monitor notifications) and accepts `current_only` and `include=created_by,monitor`. `GET/PATCH/DELETE /api/v2/downtime/{id}` fetches, updates or cancels one downtime. `GET /api/v2/monitor/{monitor_id}/downtime_matches` returns the active downtimes affecting a given monitor. The datadog-api skill in Anthropic's claude-tag-plugins repository notes that the DELETE call returns `204 No Content` and suggests adding this curl flag to see success:

```
-w '\n%{http_code}\n'
```